**How to build a protocol's references with the clinical-trial-protocol skill**

Step 4 of the clinical-trial-protocol skill, in Anthropic's anthropics/healthcare repository, tells Claude to generate protocol Section 11, References. These steps follow its instructions.

1. **Start from earlier research.** The references come from the data gathered in the skill's Step 1.
2. **Set the size.** The target is 30-60 references, organized by category, in 60-150 lines.
3. **Fill six categories.** Category A holds 5-10 FDA guidance documents. Category B holds 10-20 similar clinical trials. Category C holds 5-10 device-specific references and applies only if the intervention is a device. Category D holds 10-20 items of background literature. Category E holds 2-5 pieces of intervention documentation. Category F holds 5-10 regulatory references.
4. **Cite the trials that informed the design.** Each one gives authors, title, journal, year, volume and pages, followed by its ClinicalTrials.gov NCT identifier:

```
[Authors]. [Title]. [Journal]. [Year];[Vol]:[Pages]. ClinicalTrials.gov Identifier: NCT[number].
```

5. **Format the background literature.** Key publications on the disease, the intervention's mechanism and prior studies use AMA or Vancouver citation style.
6. **List the manufacturer's documents.** These are the Investigator's Brochure or IFU (Instructions for Use), with version and date, and a device's technical specifications. An entry is marked TBD if needed:

```
- [Manufacturer]. [Drug/Device Name] Investigator's Brochure/IFU. Version [X]. [Date]. [Mark TBD if needed]
- [Manufacturer]. [Device Name] Technical Specifications. [Date]. [Mark TBD if applicable]
```